**Code review: a homemade acceptance rule for Claude agent experiments (Python)**

The team's own script decides whether a configuration change stays:

```python
def keep(new_score, old_score):
    return new_score > old_score
```

**Comment 1: a score alone is too little evidence.** The Claude API skill's `hillclimb` command proposes one change per round, runs the full task set, and keeps the change only when the number moved and the predicted mechanism appears in the usage data. In Anthropic's first tau2-bench retail search, `low` effort on Claude Opus 5 was kept because held-out runs of 42 and 46 averaged 44.0 against a floor of 43, mean cost was $0.1187 against a $0.1208 gate, and output tokens dropped 34% while calls stayed flat. Suggested rewrite:

```python
def keep(runs, floor, mean_cost, gate, mechanism_seen):
    mean = sum(runs) / len(runs)
    return mean >= floor and mean_cost <= gate and mechanism_seen
```

**Comment 2: add a confirmation stage.** `hillclimb` stops after three empty rounds in a row and confirms its winner on fresh runs. The `low` effort step held up in a three-run confirm after the search (77.8%, versus 76.0% at default effort). Two prompt edits on Claude Sonnet 5 did not: each reached 79.8% on two runs, then scored 74.3% and 73.7% on three fresh ones. Identical runs of one starting configuration differed by as many as 5 tasks in 57.

**Comment 3: handle weak candidates.** The first search left the edit that fell to 74.3%, an order lookup after login, in place as cost-neutral. It reverted a transfer-to-human edit that fixed 3 cases and broke 10. It skipped a third edit whose predicted gain, 0.5 tasks, was below its 2-task adoption gate. None of the three gave a lasting gain.